# Chat, Video and Scheduled Callback Names Compared in the Zoom Contact Center iOS SDK

The partner-built Zoom plugin for Claude, found in Anthropic's knowledge-work-plugins repository, has an iOS reference map in its contact-center skill. The map lists service protocols, delegate protocols and key methods of the Zoom Contact Center iOS SDK. Sorting those lists by the words in each name shows how many entries each area has.

| Word in the name | Service protocol | Interface method | Delegate protocol |
|---|---|---|---|
| Chat | `ZoomCCChatService` | `chatService` | `ZoomCCChatServiceDelegate` |
| Video | `ZoomCCVideoService` | `videoService` | none listed |
| Scheduled callback | `ZoomCCScheduledCallbackService` | `scheduledCallbackService` | none listed |
| ZVA | none listed | `zvaService` | none listed |
| No qualifier | `ZoomCCService` | none listed | `ZoomCCServiceDelegate` |

Chat is the only area with a name in all three columns. The four entries in the service protocol column are the map's full list of service protocols.

Video has no delegate protocol named after it in the map, but it has a method group of its own. That group holds one key method, `handleRejoinVideoOpenURL:item:videoDelegate:complete:`.

A few names fall outside the table. The map counts six key interface methods, and the two not shown above are `sharedInstance` and `getCampaigns`. It counts three delegate protocols, and the remaining one is `ZoomCCAppLifecyleDelegate`, which the map spells with "Lifecyle".

The rows reflect matching words only, since the map lists these names without describing how they relate to one another.